**When an edited plugin listing does not show up**

An edit to a plugin's marketplace listing may not reach the people who already have the plugin in Claude Code. For most such edits, either a new version or a reinstall is required before they arrive. Version 2.1.340 of Claude Code introduced this on December 8, 2026, and it applied to plugins that come from third-party marketplaces.